`get_test_data(prompt_template, examples, custom_planning=None)` is the Claude Cookbook helper that generates one synthetic test case with the Anthropic Python SDK. It builds the request text with `format_prompt_template_for_synth_evals`, which wraps the template in instructions to invent variable values. That text is sent as a single user message, and Claude's text is returned. In the notebook, `CLIENT` is `anthropic.Anthropic()` and `MODEL_NAME` is `"claude-sonnet-5-5"`.

```python
synth_eval_prompt_ready = format_prompt_template_for_synth_evals(prompt_template, examples)
messages = [{"role": "user", "content": synth_eval_prompt_ready}]
response = CLIENT.messages.create(
    max_tokens=8000,
    messages=messages,
    model=MODEL_NAME,
)
```